**Labeling a session with its purpose**

Setting a source identity, the label that later selects a session's S3 permissions, is its own STS action: `sts:SetSourceIdentity`. For the transcripts and review roles of a customer-held Amazon S3 bucket in Enterprise Frontier Safeguards (EFS), only values on the role's allowed list are accepted. Callers must be in Anthropic's AWS organization and match the role's caller ARN pattern, and roles under a path are excluded. No external ID is tested for this action. The Terraform setup file calls the statement `AnthropicRolesNameTheirPurpose`.